Ingrid leads a data team and finds long account IDs hard to review. She would like to point her access rule at an account by its readable name, or at least see that name when inspecting the rule.

She can do the second but not the first. In the Anthropic Terraform provider (public beta), the `anthropic_federation_rule` resource exposes `target.service_account.service_account_name`, a read-only String. It holds the display name of the service account, the identity that the rule's tokens act as, at read time. The attribute is ignored on writes, so it cannot select or rename an account. Ingrid chooses the account with `service_account_id`, the tagged ID of the service account to mint tokens for:

```terraform
target = {
  service_account = { service_account_id = "svac_01SDCCSbTxrXDpWc1phhtcfK" }
}
```

She then reads `service_account_name` back to confirm which account the ID refers to.